**We're automating our infrastructure and want our Claude organization's setup handled by code too. Which API covers that, and how long has it been around?**

Look at the Admin API. Anthropic released it on November 21, 2024, allowing users to manage their organization's resources programmatically.

One later change affects how such scripts authenticate. As of January 7, 2027, API keys could by default no longer perform sensitive actions, such as inviting members, in a Claude Console organization, and an access token was the recommended replacement. The same update let the Admin API manage admins in most Claude Console organizations, so requests to remove admins or change their role, which used to fail, could now succeed. Review any member-sync script with that in mind.